**I'm new to this. If Claude didn't have enough information for part of the minutes, how would I know which bits are unfinished?**

Those parts are flagged. The board-minutes skill in Anthropic's corporate-legal plugin (anthropics/claude-for-legal on GitHub) tells Claude to flag any section whose content is a placeholder and needs the attorney's input before the minutes are accurate. A placeholder is stand-in text marking content that still has to be supplied. For example, when no meeting materials were provided, the skill has Claude insert `[PLACEHOLDER — summarize discussion here]` for a discussion summary instead of fabricating what was said. The flags show the attorney which sections to complete.